**Letting a scheduled task or `/loop` run a skill with nobody watching**

Scheduled tasks and the `/loop` command in Claude Code stop to ask before they run certain skills, a change that arrived in version 2.1.325 on November 13, 2026. The skills affected are those declaring hooks or `allowed-tools`. For such a skill to proceed without waiting for an answer, add a rule of the form `Skill(name)` to `permissions.allow`.